Sofia is logged in to Claude Code with her claude.ai account, and interactive sessions work. After she adds `--bare` to a script for faster startup, the run can't authenticate. Setting `CLAUDE_CODE_OAUTH_TOKEN` doesn't help either.

Claude Code's bare mode ignores the claude.ai login, the Console login and the `CLAUDE_CODE_OAUTH_TOKEN` variable. To reach the Anthropic API in this mode, Sofia has two options. She can create a key in the Claude Console at https://platform.claude.com and set it as `ANTHROPIC_API_KEY` in the environment, or she can supply an `apiKeyHelper` in the JSON she passes to `--settings`.

Her teammate, who runs Claude Code through Amazon Bedrock, needs no change. Amazon Bedrock, Google Cloud's Agent Platform and Microsoft Foundry continue to read their own provider credentials as usual in bare mode.